**What exactly do I delete from developers' machines so our Enterprise Admin Console settings take over for Claude Code? And can the announcement wait until next week?**

Remove whichever form of Claude Code managed settings you deployed: the `managed-settings.json` file along with any drop-in files, the MDM profile, or the registry policy. Start with the pilot developers' computers, after you've moved the settings into the console and turned on sign-in from Claude Code. Leave the Claude Desktop configuration profile where it is.

The announcement shouldn't wait. Send the sign-in instructions straight away, on the same day, because until a developer signs in, that computer has neither the old file nor your console settings in effect.